"How good is the usual response?" and "does it ever do something irreversible?" are different questions, and an eval of a Claude API application should combine its scores differently for each. An average answers the first. For the second, one data deletion among many easy passes barely moves an average, so fail-on-any or worst-case scoring captures the risk better. Picking the combining method this way is what it means for aggregation to match the question.